**Q: `anthropic-ai/sdk` or `@anthropic-ai/sdk`? I see both spellings and figured one is a typo.**

Neither is a typo. They are two different Anthropic client SDKs for the Claude API. The name with the `@`, `@anthropic-ai/sdk`, is the TypeScript SDK on npm, and it supports Node.js, Deno, Bun, and the browser. The name without it, `anthropic-ai/sdk`, is the PHP SDK on Packagist, which uses value objects and the builder pattern. The version numbers won't help you tell them apart, because the latest release of both is `1.25.0`. Go by registry and language instead: npm with the `@` for TypeScript, Packagist without the `@` for PHP.